NetSuite and Xero are two of the ledgers that can feed the cash-flow-snapshot skill in Anthropic's small-business plugin. NetSuite supplies accounts receivable (AR), accounts payable (AP), fixed costs and the cash balance, reached through reports and SuiteQL. Xero supplies aged receivables, bills, bank account balances and the organisation record, which holds the currency and the financial year. Either one provides the forecast's ledger data when it is the system the owner has connected.